**Can our Claude Managed Agents setup live in git, so prompt changes get reviewed like any other change?**

Yes, and that is the recommended approach. Define your agents (model, system prompt, tools) and your environments as files under version control, then sync them to the platform with `ant apply`, a command of the Anthropic CLI, `ant`. The CLI then handles creating and updating those resources. Your application, whether PHP or otherwise, keeps only the stored agent ID and starts sessions with it; in the PHP SDK that is `$client->beta->sessions->create`. Creating agents and environments through SDK calls such as `$client->beta->agents->create` remains available for situations where you have to provision programmatically, and in production those calls belong in setup.